**Q: We issued a hold a while back using claude-for-legal, and discovery has turned up new topics. When does the tool remind custodians, and what will it ask me for?**

The `--refresh` mode of the litigation-legal plugin's legal-hold skill handles this periodic reaffirmation. It drafts a refresh notice when the matter's `next_refresh` date is earlier than today, or whenever you invoke it manually, so you do not have to wait for the date. The cadence defaults to 6 months and can be adjusted per matter.

It takes three inputs:

1. Scope changes since the last refresh, such as new topics surfaced in discovery, new custodians or new systems.
2. Custodians to add or remove.
3. Re-confirmation language.

You review scope changes before the refresh notice goes out, even when the date has come due.